**Tabletop transcript: a stolen Owner session and a Claude Enterprise MCP tunnel**

*Facilitator:* An Owner reports that someone else may have used their claude.ai session. We run an MCP tunnel, which carries Claude's requests to MCP servers in our network. What's at risk?

*Engineer:* Our private keys never left the cluster, and Anthropic encrypts each request to our proxy in a TLS session. I'd call the traffic safe.

*Security lead:* It isn't. An Owner or Primary Owner can create a connect token and a setup token. With both, an attacker adds their own certificate authority (CA), runs a proxy that Anthropic trusts, and reads our requests along with the OAuth tokens in them. The TLS session doesn't block impersonation.

*Engineer:* We revoked the setup token right after the Helm install.

*Security lead:* That's the correct step after setup, on Helm or Docker Compose, because a live setup token is half of a dangerous pair. An Owner's session can simply create new tokens, though.

*Facilitator:* Are there other ways to the same result?

*Security lead:* A connect token together with a private key works, whether the key is our CA's or our server certificate's. A compromised content delivery network (CDN) is another: it can steal both tokens in transit or steal an Owner's session, and the TLS session won't keep it from adding a CA and receiving our requests.

*Facilitator:* Which procedure do we start?

*Security lead:* The compromise response. It applies when an Owner's account, a private key, or both tokens could be exposed. The leak response covers the case where just one kind of token could be exposed.